Not wanting to track conversation history in application code points a Claude Platform developer toward sessions, which keep history and files and are part of Claude Managed Agents. In that same product, the tool loop and multiagent orchestration are run by Anthropic. The opposite arrangement, where the developer's own code holds the history and implements the tool loop, describes building on the Messages API.